# Choosing a transparency log endpoint

The Access Transparency transparency log is a beta part of the Compliance API for eligible customers. It commits to its entries, called leaves, through signed checkpoints. The endpoint to call depends on the question being asked.

| Question | Endpoint |
| --- | --- |
| Does the latest checkpoint extend one I kept? | `GET /v1/compliance/transparency_log/consistency?from={size}` |
| Is this event in the log? | `GET /v1/compliance/transparency_log/inclusion?leaf_index={index}` |
| Can my client compute proofs itself? | `GET /v1/compliance/transparency_log/tile/{level}/{index}` |
| What bytes do the leaves hold? | `GET /v1/compliance/transparency_log/tile/entries/{index}` |

**Pick consistency** when you hold an earlier checkpoint. Pass its tree size as `from`, a required integer. `organization_id` is optional.

**Pick inclusion** when an Activity Feed event shows a `transparency_log_leaf_index`. Until inclusion is verified, that number only says where to look.

**Pick hash tiles** when you use a tlog-tiles client, which builds proofs from binary tiles of concatenated 32-byte SHA-256 hashes.

**Pick entry bundles** when you need the leaves themselves. The `application/octet-stream` body is a sequence of entries, each preceded by its length as a big-endian `uint16`.

Both tile endpoints share one addressing scheme, taken unchanged from tlog-tiles, along with the same caching and errors. Indexes in large trees take the form `x001/234`, and appending `.p/{width}` selects a partial tile. A malformed `level`, `index` or width gets `400`, while a position past the current tree size gets `404`.